**Q: I'm new to this. What does "customizability" mean when people talk about self-hosting Claude Code?**

It refers to preparing the tooling ahead of time. Self-hosted environments, which Anthropic announced in public beta on August 6, 2026, run Claude Code sessions on an organization's own infrastructure. The organization can pre-install compilers, SDKs (software development kits) and internal CLIs (command-line tools) in that environment so that every session starts ready to build. Anthropic listed customizability among the key reasons that organizations in its preview program adopted self-hosted environments, together with network access and compliance.